**Enterprise Admin Console sign-in and the features it turns off**

An Enterprise Admin Console sign-in keeps three Claude Code features off: cloud sessions, voice mode and claude.ai connectors. Claude Code 2.1.359, released January 5, 2027, changed these features to be off under that sign-in even when the user sets `ANTHROPIC_BASE_URL` personally. Setting the variable is therefore not a way to turn them on.